`argument` is a required parameter of the `completion/complete` request, which a Model Context Protocol (MCP) client sends to a server for completion options, in schema version 2026-07-28. It is an object with two strings, both required. `name` gives the name of the argument, and `value` gives the value of the argument to use for completion matching.

```json
"argument": {
  "name": "language",
  "value": "py"
}
```